**Old token measurements and the 100,000-token line**

A prompt that measured 85,000 tokens on Claude Haiku 4.5 would land near 110,000 after an increase of approximately 30 percent, enough to cross the 100,000-token pricing threshold of Claude Haiku 5.5. That increase is what to expect for the same text on Claude Haiku 5.5. The cause is its tokenizer, the newer one used by Claude 4.7 and later models.